**Q: So my long Claude Code workflow can just sit through any number of usage-limit resets, weekly ones too, until it finishes?**

There are two caps. A dynamic workflow run that otherwise qualifies to pause at the claude.ai usage limit (Claude Code v2.1.271 or later, v2.1.319 or later in the Desktop Code tab) does so only if the limit resets within 24 hours. A weekly limit can reset further out than that, in which case the affected agent fails. The run also waits at most twice: on hitting the limit a third time, the agent fails. If agents did fail at the limit, wait for the reset and then ask Claude to relaunch the workflow to finish the run.